On Claude Platform, the stable feature called structured outputs binds a response to a schema that the developer supplies. A supported model such as `claude-opus-5-6` then answers in that shape, and application code can parse the answer. The feature exists because parsing code is fragile: if a single expected field is absent from Claude's answer, the following step of the program can break. A response might still fail to match the schema in rare cases.